**Long paths, large folders and unreachable profiles on Windows**

Support for paths of more than 260 characters decides which copy tool is suitable, and the job is finished only after confirming that no file was skipped. Storage planning should allow 10 GB or more per folder. Any profile that is out of reach gets left out, as happens when its container isn't attached. These points apply to the backup of user data that an administrator makes before changing the Windows package of Claude Desktop on third-party (3P).